A customer quote delivered as plain text looks like an unfinished draft, and that is the result a person ends up with when nobody names a format. To prevent it, skills in the Claude for Manufacturing plugin may not save a document with a `.txt` or `.md` extension; a customer quote, for instance, is saved as `.docx`. The prohibition is in the plugin's `shared/replies.md`.